**`Authorization: Bearer $ANTHROPIC_API_KEY` for batch results**

The `Authorization` header authenticates the Claude API's curl example for Retrieve Message Batch results, the endpoint that streams a Message Batch's results as `.jsonl`. Its value is the word `Bearer` followed by the API key, read here from the `ANTHROPIC_API_KEY` environment variable:

```bash
curl https://api.anthropic.com/v1/messages/batches/$MESSAGE_BATCH_ID/results \
    -H 'anthropic-version: 2026-10-21' \
    -H "Authorization: Bearer $ANTHROPIC_API_KEY"
```

This form belongs to the `api.anthropic.com` example; the AWS and Google Cloud examples use other credentials.